Sam teaches an evening course on infrastructure as code. A student asks how a stored OAuth credential identifies itself when it asks for a new access token, and whether the chosen method can be switched later.

Sam answers with the `anthropic_beta_vault_credential` resource from the Anthropic Terraform provider. The method is set in `auth.mcp_oauth.refresh.token_endpoint_auth`, a required argument of the `refresh` block. It offers three optional nested blocks: `client_secret_basic`, `client_secret_post` and `none`.

Switching comes at a cost. `client_secret_basic` and `client_secret_post` cannot be added or removed in place, so configuring or removing either of them destroys and re-creates the resource. `none` cannot be updated in place, and changing it also destroys and re-creates the resource. A student who moves a credential from `client_secret_basic` to `client_secret_post` removes one block and configures another, which means Terraform replaces the credential.